The earnings-analysis skill in Anthropic's financial-services repository ends its material-gathering step with seven red flags, and tells Claude to stop if any one is true. They are: the earnings materials were not actually searched for or accessed; the work rests on memory or training data instead of current documents; the release date is more than 90 days old; the exact release date cannot be stated; the transcript date does not match the release date; the materials show different quarters; and the first result was grabbed without verifying the date.